**Writing a raw HTTP client with no SDK. What's the proper handling of `api_error`?**

HTTP 500 `api_error` from the Claude API reports an unexpected failure inside Anthropic's systems. Handle it in this order:

1. Check the error type. A 500 that carries `timeout_error` is a timeout, not an `api_error`.
2. Read the `x-should-retry` response header. If its value is `false`, don't retry.
3. When you do retry, honor `retry-after` if present, use backoff, and set a retry limit.
4. If the error persists, contact support and include the request ID.

Log that ID on every failure. The error response includes it in the `request_id` field.